Told only that "we use Claude through Amazon," a contractor building a restaurant menu translator in Java sees two dependencies that both look like Amazon options, and two more that both look like Google options. He needs to know which name belongs to which offering.

Each is a separate artifact of the Anthropic Java SDK. `anthropic-java-aws` is for Claude Platform on AWS, and it is distinct from `anthropic-java-bedrock`. On the Google side, `anthropic-java-google-cloud` is for Claude Models on Google Cloud (Anthropic managed) and is in beta, while `anthropic-java-vertex` is its own artifact.

The contractor should ask which offering the client actually uses. If the answer is Claude Platform on AWS, he adds the matching artifact beside the main one, at the same version:

```groovy
implementation("com.anthropic:anthropic-java:3.24.0")
implementation("com.anthropic:anthropic-java-aws:3.24.0")
```